**Q: I've run Zoom webhooks for years and always had to deal with events from the whole account. Am I right that Meeting SDK events only come from the meeting the user joined?**

You are. The guide "Retrieve Meeting Details and Subscribe to Events", part of the Zoom plugin in anthropics/knowledge-work-plugins, contrasts the two approaches on scope, location and authentication. Zoom Meeting SDK events are meeting-specific, meaning they cover only the joined meeting. They arrive client-side in the browser, and authentication uses an SDK signature, which is a JSON Web Token (JWT). Webhooks and WebSockets are account-level and cover all meetings. They are handled server-side, and the guide lists an OAuth access token as their authentication.